**Markdown or JSON: The Two Text Formats of a Sample MCP Tool**

Anthropic's mcp-builder skill (in the anthropics/skills repository) has a Node/TypeScript MCP Server Implementation Guide for projects on v1 of `@modelcontextprotocol/sdk`. Its invented search tool, `example_search_users`, lets the caller pick an output format through the Zod field `response_format`, written as `z.nativeEnum(ResponseFormat).default(ResponseFormat.MARKDOWN)`. `ResponseFormat` is a TypeScript enum whose values are "markdown" and "json".

| | 'markdown' | 'json' |
|---|---|---|
| Intended for | Human-readable output | Machine-readable output |
| Used when omitted | Yes, it is the default | No |
| How the text is made | Lines assembled and joined with newlines | `JSON.stringify(output, null, 2)` |
| Content of the text | A heading, a count of users found and shown, a section per user | The full structured output object |

The branch in the handler looks like this:

```typescript
let textContent: string;
if (params.response_format === ResponseFormat.MARKDOWN) {
  const lines = [`# User Search Results: '${params.query}'`, "",
    `Found ${total} users (showing ${users.length})`, ""];
  for (const user of users) {
    lines.push(`## ${user.name} (${user.id})`);
    lines.push(`- **Email**: ${user.email}`);
    if (user.team) lines.push(`- **Team**: ${user.team}`);
    lines.push("");
  }
  textContent = lines.join("\n");
} else {
  textContent = JSON.stringify(output, null, 2);
}

return {
  content: [{ type: "text", text: textContent }],
  structuredContent: output
};
```

In the Markdown version, each user's section is headed by the name with the ID in parentheses, followed by the email and, when one exists, the team. The format choice affects only `textContent`. Both paths end at the same return statement, which pairs the text with `structuredContent: output`, so a caller who asks for Markdown still receives the structured data. The guide's comment on that field calls it the "Modern pattern for structured data."